A gym owner hiring a front desk manager knows she cares about problem-solving and teamwork, but she wonders how many questions to prepare for each and how to lay them out. The job-post-builder skill in Anthropic's small-business plugin recommends a Competency Question Bank within the interview guide. For each competency, the bank includes 4–6 behavioral questions, which ask about real past situations, and 2–3 follow-up probes for going deeper. Each entry is headed by the competency's name and a one-sentence description of what good looks like:

```
#### [Competency Name]
*What we're evaluating:* [1-sentence description of what good looks like]
```

The questions come next, and the follow-up probes come after them. The gym owner would repeat this format once for every competency on her list.